**UI Toolkit questions compared with React Native and Flutter questions in the Zoom Video SDK**

"Forum-Derived Top Questions (Video SDK)" is a checklist of recurring developer questions about the Zoom Video SDK. It is a reference file of the video-sdk skill in the partner-built Zoom plugin, found under `partner-built/zoom-plugin` in Anthropic's knowledge-work-plugins GitHub repository. Two of its groups of questions line up with two of the routing questions it says to ask first: UI style (UI Toolkit or Custom UI) and platform (Web, React Native, Flutter or Linux). A third routing question asks what is being built, whether a group session, a 1:1 call, an audio-only room, recording, screen share or something else.

| | UI Toolkit | React Native / Flutter |
|---|---|---|
| Related routing question | UI style | Platform |
| Common asks | Retrieving errors and logs; capturing images or snapshots; detecting screen sharing | Permissions (camera/mic); native build issues; background/foreground behavior; audio routing and device disconnects |
| Versions to establish | UI Toolkit version and SDK version | Platform version and SDK wrapper version |
| Next move | Clarify which surfaces the Toolkit abstracts and what requires underlying SDK APIs | Ask for minimal reproduction steps and logs |

Both answer patterns begin with a pair of version numbers, and they diverge after that. With the UI Toolkit, the follow-up is an explanation of where the Toolkit's abstraction ends and direct SDK calls become necessary. With React Native and Flutter, the follow-up is a request for evidence from the developer, in the form of the smallest set of steps that reproduces the problem along with the logs.